**Q:** After moving our batch code to `client.Beta.Messages.Batches`, I renamed the outer structs, but the `Messages: []anthropic.MessageParam{...}` line in each request is still a problem. Aren't messages the same everywhere in the Claude Go SDK?

**A:** They are not. The message type changes along with the batch types. In a beta batch on the Message Batches API, each request's parameters are a `BetaMessageBatchNewParamsRequestParams`, and its `Messages` hold `BetaMessageParam` values. `MessageParam` belongs to the non-beta path, where the parameters are a `MessageBatchNewParamsRequestParams` sent through `client.Messages.Batches`.

| Path | Request parameters | Element of `Messages` |
|---|---|---|
| Non-beta | `MessageBatchNewParamsRequestParams` | `MessageParam` |
| Beta | `BetaMessageBatchNewParamsRequestParams` | `BetaMessageParam` |

Change whatever code assembles the conversation so that it produces `BetaMessageParam` values for the beta batch.